The checklist for a car-wash loyalty messaging platform's no-retention rollout has a step reading "admin signs Anthropic's agreement". The developer who owns the checklist wants to add conditions under which the admin should stop and ask for help.

The agreement is the **Platform Zero Data Retention terms**, found under **Programs** in Anthropic's Verification Portal. In three cases the company asks its Anthropic account team before going further:

1. It accepted zero data retention (ZDR) terms earlier, or it has only non-promptable offerings. These terms might not be needed at all.
2. The portal doesn't show the terms.
3. The portal offers to link the organization to another one. The company can't undo a link itself.

The third case deserves bold type on the checklist, because accepting the terms in one linked organization can also turn on ZDR in the others.